# Settings that steer the new defaults in Claude Code 2.1.339

Several defaults moved in Claude Code 2.1.339, and each has a setting or variable attached to it.

| Area | Behavior in 2.1.339 | Control |
|---|---|---|
| Remote Control startup | It asks in the terminal before turning on by default. | Admins can still turn it on with `remoteControlAtStartup` in MDM or `managed-settings.json`. |
| Remote Control now off | `disableRemoteControl` is read differently. | Remove `disableRemoteControl: true` from the settings files to get it back. |
| Account dialog | "This session belongs to another account" offers "don't ask again". | `CLAUDE_CODE_DISABLE_ACCOUNT_DIALOG=1` turns the dialog off. |
| Reads outside working directories | Auto mode's one-time question before the first such read was removed. | `permissions.blockReadsOutsideWorkingDirectories` still blocks these reads. |
| VS Code panel | New installs start in the new look. | Turn off `claudeCode.newLook` in the settings to go back. |

Three of these rows come with related additions. For accounts, the terminal now prompts before a conversation continues on a different account or organization than it started on, offering to exit, change login or continue in a copy. For auto mode, the release replaced refusals with questions in more cases when the safety check can't run, both for actions and for new hosts that sandboxed commands try to reach.

The VS Code new look gained features that weigh on the choice to keep it: suggested follow-up tasks that one click starts in a new session, Find in the chat with Ctrl+F (Cmd+F on macOS), session renaming by Claude, and forms for answering MCP servers that ask for input.